**Do I have to write my own retry code to switch models when one fails?**

*I was about to wrap my Python Agent SDK calls in a loop that tries a second model, then a third. Is anything built in? Also, where do beta features go?*

`ClaudeAgentOptions` has fields for both needs. `model` takes a Claude model alias or a full model name. `fallback_model` names the model to use if the primary model fails, and it accepts a comma-separated list, so one string can hold several models. Both fields default to `None`.

```python
from claude_agent_sdk import ClaudeAgentOptions


def build_options(primary, backups):
    return ClaudeAgentOptions(
        model=primary,
        fallback_model=",".join(backups),
    )
```

Beta features are enabled through `betas`, a `list[SdkBeta]` that defaults to `[]`.